**What's `agent_toolset_20260401`? I keep seeing it in Claude Managed Agents snippets with no tool definitions next to it.**

It is the type name of the built-in toolset in Claude Managed Agents (beta). One entry in the agent's `tools` list gives the agent that toolset, as in this Python call:

```python
agent = client.beta.agents.create(
    name="Task Runner",
    model="claude-opus-5-6",
    tools=[{"type": "agent_toolset_20260401"}],
)
```

Built-in tools run automatically inside the session sandbox, which handles bash, file operations and code execution. For anyone coming from a Messages API loop, this removes a provisioning job: you no longer stand up a sandbox of your own for code that the agent generates.